The Chatbase plugin's listing in the Claude marketplace gives four example requests for Claude in a Chatbase workspace. They are: "Find the questions my agent couldn't answer this week and turn the top ones into Q&A." "Rank today's leads as hot, warm or cold." "Our return window is now 45 days, not 30: update my agent." "Write this week's support report for leadership." The agent in these requests is the user's Chatbase AI support chatbot.